**Every step in my workflow waits about 20 minutes for a human sign-off. Should I keep refreshing the short cache in between?**

Use the 1-hour prompt cache setting instead. Keep-alive requests are small calls that refresh the 5-minute cache during a wait, and in Anthropic's Claude Sonnet 5.5 measurements they cost more than the 1-hour setting whenever a pause of 6 minutes or more came before every turn. Re-billing each keep-alive session's own tokens at 1-hour prices, keep-alive was 7% more expensive at 6-minute pauses, 9% to 10% more at 20 minutes, and 66% to 73% more at 45 minutes. Compared run by run against the actual 1-hour sessions, the 45-minute penalty was 64% to 80%.